**Since the browser-use-demo runs in a container, it's fine to log in to my own accounts there, isn't it?**

No. The `browser-use-demo` quickstart in Anthropic's `claude-quickstarts` repository does run its browser in a containerized environment, but its README gives warnings that apply despite that isolation. It says not to enter personal credentials or sensitive information, because this is a demonstration tool. It also tells users to be cautious about the websites they visit, since some sites may have anti-automation measures. The same list adds that the demo is not for production use and is meant for learning and development purposes only.